Leila moved her team's prompt shortcuts into subfolders, and a teammate asked which name to type for the file `.claude/commands/frontend/component.md`. Others forget what arguments a shortcut expects, and one shortcut ought to run on a particular model.

These shortcuts are custom slash commands in Claude Code, and three July 2025 releases addressed her questions. Version 1.0.45 (July 10, 2025) restored namespacing based on subdirectories, so that file became `/frontend:component`, not `/component`. Version 1.0.54 (July 19, 2025) added `argument-hint` to the frontmatter, the metadata block at the top of the command file, which gives Leila a place to hint at the expected arguments. Version 1.0.57 (July 23, 2025) added support for specifying a model in slash commands.

A team on 1.0.57 or later has received all three changes.